**"Couldn't verify your organization's settings right now. Please try again in a moment."**

Claude Tag, which answers `@Claude` mentions and direct messages in Slack, sends this reply when it can't check the organization's scheduled tasks setting in the moment. Scheduled tasks are called Routines in a related reply. The message means that the check couldn't complete. It doesn't mean that scheduled tasks are off. Wait a moment and mention Claude again.